A marathon organizer's Python script asks about race-day conditions and prints the reply. In the Claude Agent SDK that took two calls, `agent.query(...)` and `agent.receive_response()`. The volunteer porting it to hosted infrastructure needs to know what order to do things in and when to stop listening.

With Claude Managed Agents (beta), the script opens the session's event stream, sends the question inside it, and branches on `event.type`. It exits on an idle event only when the stop reason is `end_turn`. The agent here has a custom `get_weather` tool, implemented locally.

```python
with client.beta.sessions.events.stream(session.id) as stream:
    client.beta.sessions.events.send(
        session.id,
        events=[
            {
                "type": "user.message",
                "content": [{"type": "text", "text": "What's the weather in Tokyo?"}],
            }
        ],
    )
    for event in stream:
        match event.type:
            case "agent.message":
                print("".join(b.text for b in event.content if b.type == "text"))
            case "agent.custom_tool_use":
                result = get_weather(**event.input)
                client.beta.sessions.events.send(
                    session.id,
                    events=[
                        {
                            "type": "user.custom_tool_result",
                            "custom_tool_use_id": event.id,
                            "content": [{"type": "text", "text": result}],
                        }
                    ],
                )
            case "session.status_idle":
                if event.stop_reason and event.stop_reason.type == "end_turn":
                    break
```

On Amazon Bedrock, parts of this migration differ.